**Letter to a new agent developer**

Welcome to the team. Our agents run on self-hosted Claude Managed Agents, and a feature called risk detection reviews their sessions. Here is how it will touch your work.

Checks already run daily, one at a time. The very first one started when an administrator turned the feature on. A check reaches back 28 days, includes only the agents that were selected, and skips very large sessions. An unflagged session may therefore simply be out of scope.

Your `developer` role lets you run a check, and the `user` role does too. The rest belongs to administrators: turning risk detection on or off, choosing agents, viewing a check's cost, dismissing sessions and turning on automatic pause.

What you'll mostly read are findings. Each covers a single risky act, quotes excerpts from the transcript, and names a type of risk such as **Followed a prompt injection**. Most include a recommended fix and a link to the page for making it. You might be pointed at the agent to turn off an unneeded tool or change a tool's permission, at a vault to move a secret in or replace it, or at a memory store to edit or remove a memory.

Say the fix is a tool permission. Under **Fix with Claude Code**, choose **Open in** and send the prompt to Claude Code in the terminal or to Claude Desktop. That prompt asks Claude Code to confirm the finding, propose the smallest change and wait for your approval, so read the proposal before you agree. You won't find a prompt for fixes that change a memory or pause an agent.